The travel assistant in a hotel booking app explains its weather lookup to Claude in a paragraph of prompt text, then hunts through the reply for a city name. Its developer wants to state exactly which arguments the lookup takes. In the Claude Messages API, a tool definition does this job. It is an entry in the request's `tools` array with three fields: `name` identifies the function, `description` says what it does, and `input_schema` lays out its arguments.

```json
{
  "name": "get_weather",
  "description": "Get current weather for a location",
  "input_schema": {
    "type": "object",
    "properties": {
      "location": {"type": "string", "description": "City name"}
    },
    "required": ["location"]
  }
}
```

The schema has `"type": "object"`. Each argument appears under `properties`, here with its own type and description, and the `required` list names the mandatory ones. This JSON goes directly into the raw HTTP request body.